**I already activated an External Storage, then our plans changed. Too late to delete it through the Admin API?**

Activation alone doesn't block a delete. In customer-owned storage for Enterprise Frontier Safeguards (beta), an External Storage is Anthropic's record of your Google Cloud Storage bucket, and you can delete it only if no workspace has ever used it. Its status is then `pending_configuration` or `available`, and an activated but unused record is `available`. With the Python SDK:

```python
import anthropic

client = anthropic.Anthropic()

deleted = client.beta.organization.external_storage.delete(
    "estrg_01SDCCSbTxrXDpWc1phhtcfK"
)

print(f"id: {deleted.id}")
```

Anthropic deletes the record at once. Your bucket and Anthropic's grants remain in your Google Cloud project. If the call fails, look at `error.details.error_code`.